AI Agents for GoHighLevel is a plugin from MakeBox for managing GoHighLevel chat, phone and studio AI agents from Claude. Its listing in the Claude plugin marketplace describes how far a MakeBox plan extends: "One MakeBox plan covers all the tools and all MakeBox plugins for GoHighLevel." By that statement, the plan is not tied to this one plugin.